**One collector for all Claude Desktop on 3P telemetry streams**

A single OpenTelemetry collector can take in everything that the Claude tab, Code sessions, and the desktop app itself export from Claude Desktop on third-party (3P). Point `otlpEndpoint` at the collector's OTLP/HTTP receiver, the one that accepts the OpenTelemetry protocol over HTTP and by convention listens on port 4318, as in `https://otel-collector.example.com:4318`. Then choose `http/protobuf` as the transport. It is the default of three options, the others being `http/json` and `grpc`, and the choice is made with the `otlpProtocol` key.